Fakechat's web chat, which runs on localhost for Claude Code, supports two features named in its marketplace listing: file upload and edits. The Claude plugin marketplace describes Fakechat as a "test surface with file upload and edits," so both capabilities are part of the iMessage-style chat that the plugin provides for testing.